**Memo to the primary owner: which scopes each Spend Limits API tool needs**

You create Enterprise Admin API keys for our Claude Enterprise organization in claude.ai, and you select each key's scopes. This memo maps the scopes to the Spend Limits API so that each tool receives what it calls for.

The rule follows the HTTP method. Every `GET` needs `read:spend_limits`. Every `POST` and `DELETE` needs `write:spend_limits`. The API has eight endpoints in two resources of four, and each resource divides evenly between reads and writes.

| Resource | Call | Scope |
| --- | --- | --- |
| Spend limits | `GET /v1/organizations/spend_limits/effective` | `read:spend_limits` |
| Spend limits | `GET /v1/organizations/spend_limits/{spend_limit_id}` | `read:spend_limits` |
| Spend limits | `POST /v1/organizations/spend_limits` | `write:spend_limits` |
| Spend limits | `DELETE /v1/organizations/spend_limits/{spend_limit_id}` | `write:spend_limits` |
| Increase requests | `GET /v1/organizations/spend_limit_increase_requests` | `read:spend_limits` |
| Increase requests | `GET /v1/organizations/spend_limit_increase_requests/{id}` | `read:spend_limits` |
| Increase requests | `POST /v1/organizations/spend_limit_increase_requests/{id}/approve` | `write:spend_limits` |
| Increase requests | `POST /v1/organizations/spend_limit_increase_requests/{id}/deny` | `write:spend_limits` |

**The weekly summary script** only reads. It calls the `effective` endpoint, which returns every current member with the resolved limit, the `source` of that limit and the period-to-date spend. It can also look up a single limit by its spend limit ID. The read scope is enough.

**The approval tool** handles members' requests for a higher limit. It lists the requests or opens one, which gives the admin the context needed to decide, and then it approves or denies. Listing is a `GET` and both decisions are `POST` calls, so this tool needs both scopes. Denying a request requires `write:spend_limits` just as approving does.

When either tool is tested with cURL, the key travels in the `x-api-key` header, accompanied by `anthropic-version`.